A network interruption cuts a Claude Managed Agents (beta) stream while a user watches a reply appear word by word. The missed `event_delta` fragments will not be sent again, yet the finished reply is still retrievable. Buffered events emitted during the gap, the awaited `agent.message` included, are kept in the event history. The client gets them by reopening the stream and listing that history, two actions that together form the reconnect procedure.